**Worked Example: Mapping a Product Launch Request onto fal Agent**

fal Agent is a creative agent powered by Claude and offered by fal through the Claude Marketplace. This hypothetical example matches a team's needs to the capabilities that fal's listing describes.

A team has existing photos of a desk lamp and wants launch material: a cleaned-up hero image, a short video and an audio track.

**Step 1: State the goal in plain words.** The team describes what it wants in natural language. According to fal, the agent then selects the models, coordinates generation and iterates on the results.

**Step 2: Point to existing assets.** The lamp photos are in the team's library. fal Agent lets users reference images, videos and other assets from that library, which helps keep work consistent across projects.

**Step 3: Edit what already exists.** One photo has a stray cable and flat lighting. Object removal and relighting are among the transformations that fal lists for existing media, along with camera control and style transfer. The listing adds "and more," so these four are examples rather than the whole set.

**Step 4: Generate what is missing.** The video and audio do not exist yet. fal Agent creates new images, videos, audio and 3D content with leading generative models.

**Step 5: Reuse the process.** If the team expects to launch more products the same way, it can build a creative workflow. fal describes these workflows as automating multi-step tasks with reusable skills, running from initial concepts to finished assets.